**Which buttons appear when in the Zoom plugin's React recording example?**

The `RecordingControls` component in the Zoom plugin's cloud recording guide for the Zoom Video SDK for Web shows no recording buttons unless `isHost && canRecord` is true. `isHost` is a boolean prop, and `canRecord` holds the result of `recordingClient.canStartRecording()`. When the session is neither recording nor paused, the only button is "Start Recording". While recording, the host sees "Pause" and "Stop", and while paused, "Resume" and "Stop". The buttons call `startCloudRecording()`, `pauseCloudRecording()`, `resumeCloudRecording()` and `stopCloudRecording()` on the recording client, each awaited inside try/catch, as in the pause handler:

```typescript
const pauseRecording = async () => {
  try {
    await recordingClient.pauseCloudRecording();
  } catch (error) {
    console.error('Pause recording failed:', error);
  }
};
```